**Specification: an internal tool that writes review responses to an EFS bucket**

This specification describes a tool that reads Enterprise Frontier Safeguards (EFS) review cases from an Amazon S3 bucket on Claude Platform and saves our responses there.

**Permissions.** All grants go in the tool's own IAM policy. It needs `s3:GetObject` on the review folders, `s3:ListBucket` restricted by an `s3:prefix` condition, `s3:PutObject` on `review-responses/*`, and both `kms:GenerateDataKey` and `kms:Decrypt` on the bucket's key. It gets no S3 access to retained-data folders, because the same key encrypts those files.

**Encryption.** The tool writes with the bucket's default encryption. A response under a different KMS key is unreadable to Anthropic.

**What Anthropic does with the files.** Anthropic's review role reads and lists responses but cannot write, change or delete them. Sessions labelled `anthropic-efs-review-cases` or `anthropic-efs-review-responses` hold the role's grants other than deletion. Only `anthropic-efs-review-removal` deletes, and it is confined to listing versions and deleting cases, summaries and notices. The review role cannot read transcripts, and neither can the separate transcripts role that writes them.

**Deadlines.** A case can expire before anyone answers it, because every object named with the prefix `review-` expires whether or not the review is complete. We ask Anthropic for the time to respond and keep `review_expiry_days` at least 8 days above it. The default of 2555 is about 7 years, and values from 1 to 9999 are valid. A change is made by adding this to the Terraform apply:

```bash
-var "review_expiry_days=<days>"
```

Lowering it can expire older files and remove earlier versions already stored.

**Out of scope.** The project makes no edits to the bucket configuration, bucket policy, key policy, roles or role policies.